A saved observability query that reports the tokens spent on compactions, or the model involved, has to look one level down in the trace when it is migrated from the Claude API's OpenTelemetry beta. If it selected `anthropic.compaction` spans for those values, it should select the spans beneath them. The span name to filter on is:

```
anthropic.model_request
```